A platform engineer wants the shell commands that his team's coding assistant runs to stay confined, and he has heard that there is a way to step outside that confinement. He would like to close that route for everyone.

Claude Code 2.0.24 released a sandbox mode for the BashTool, the tool through which Claude Code runs bash commands. That release covered Linux and Mac. The route he heard about is an escape hatch named dangerouslyDisableSandbox.

Anthropic addressed it in Claude Code 2.0.30 by adding a sandbox setting:

```
allowUnsandboxedCommands
```

This setting exists to disable the dangerouslyDisableSandbox escape hatch at policy level. The engineer needs at least 2.0.24 on the team's Linux and Mac machines for the sandbox itself, and at least 2.0.30 for the setting that shuts the hatch.